Being slow is preferable to surprising the user, according to one TRES Finance skill for Claude Code. On that reasoning, a summary of proposed changes is shown only after Claude has retrieved the current state of the payment account, the invoice or bill, and the transaction involved in a match. The skill is tres-invoice-bill-matching, which closes ERP invoices and bills against blockchain transactions, and it names this rule "read before write".